**Does Anthropic publish complete programs I can run, or only snippets?**

*First week with the Claude API. I learn best by running something whole and then changing it. I'm using Go.*

Yes, complete programs exist. Open the Go SDK repository at `https://github.com/anthropics/anthropic-sdk-go` and look in the `examples/` directory, which holds runnable programs.

Go isn't a special case here. Every Anthropic SDK repository on GitHub ships runnable programs under `examples/`: Python, TypeScript, Java, Go, Ruby, C#, PHP and Rust. If you later switch languages or help a teammate on another stack, the same directory name applies in that language's repository, for instance `anthropic-sdk-ruby` or `anthropic-sdk-php` under the `anthropics` organization.